`CMA_SANDBOX_MAX_IDLE` sets how long a sandbox continues running once a turn is over, in Docker Compose deployments of self-hosted Claude Managed Agents. Its default is 1 minute. A companion variable, `CMA_SANDBOX_WORKSPACE_KEEP`, sets how long an idle session retains its `/workspace` volume and accepts days or hours. Both belong in `.env`. This line keeps an idle session's volume for 12 hours:

```
CMA_SANDBOX_WORKSPACE_KEEP=12h
```